`UserPromptSubmit`, `Stop`, `SubagentStart`, `SubagentStop`, `PreCompact` and `Notification` are hook events in the Python Agent SDK (`claude-agent-sdk`), all members of the `HookEvent` type. `UserPromptSubmit` is called when a prompt is submitted and `Stop` when stopping execution. `SubagentStart` and `SubagentStop` mark a subagent starting and stopping. `PreCompact` comes before message compaction, and `Notification` is called for notification events.

```python
"UserPromptSubmit"  # a prompt is submitted
"Stop"              # stopping execution
"SubagentStart"     # a subagent starts
"SubagentStop"      # a subagent stops
"PreCompact"        # before message compaction
"Notification"      # notification events
```